**A row disappears from the list**

Back from a coffee break, security analyst Farah finds that her reviewer helper's row is missing from the list under Claude's prompt. She nearly starts a replacement.

That list is the agent panel, where in-process teammates of a Claude Code agent team appear. (Agent teams are experimental and need `CLAUDE_CODE_EXPERIMENTAL_AGENT_TEAMS=1`.) A teammate row that disappears after sitting idle has been hidden, not stopped. Idle rows hide 30 seconds after the whole panel goes idle, and a row reappears on that teammate's next turn. Farah can bring it back by sending the teammate a message by name, so no replacement is needed.

A second rule also shortens the panel. When more than three teammates are idle, their surplus rows collapse into a single `N idle agents` row, and pressing Enter on it expands the group.